"We run Claude on AWS" leaves open which image rules apply, because three AWS offerings support Claude vision and all are stable. If images must be base64-encoded, may be at most 5 MB each in that encoded form, and have to fit within a lower total request size, the offering is Amazon Bedrock or Amazon Bedrock (bedrock-runtime). The offering listed as stable without any such note is Claude Platform on AWS.